**Listing my Claude Managed Agents session's output files took the `anthropic-beta` header. Surely fetching one of those files takes it too?**

The download request goes without it. To pull down a file that the agent wrote to `/mnt/session/outputs/`, call `https://api.anthropic.com/v1/files/$FILE_ID/content` with two headers, `x-api-key` and `anthropic-version: 2026-10-21`. The `anthropic-beta: managed-agents-2026-04-01` header accompanies the listing call, `GET /v1/files?scope_id=$SESSION_ID`, and is absent from the download. Put the file's ID in the path before `/content`, and let cURL's `-o` option save the response to disk.

```bash
curl "https://api.anthropic.com/v1/files/$FILE_ID/content" \
  -H "x-api-key: $ANTHROPIC_API_KEY" \
  -H "anthropic-version: 2026-10-21" \
  -o downloaded_file.txt
```